Marketing's effect on revenue can be counted in two ways. Counting every deal that marketing touched captures its broader impact, and that total is marketing-influenced revenue. Counting only deals that originated with marketing captures its direct contribution, and that total is marketing-sourced revenue. The distinction is drawn in the performance-report skill, which belongs to the marketing plugin in Anthropic's knowledge-work-plugins GitHub repository.